The playground plugin, kept in Anthropic's claude-plugins-official repository on GitHub, supplies a skill named `playground`, whose instructions carry the title "Playground Builder". The skill creates interactive HTML playgrounds. These are self-contained, single-file explorers in which a user configures something visually through controls, watches a live preview of the result, and copies out a prompt. Adding the plugin to a Claude Code configuration enables the skill.